Mechanics at a tractor repair shop ask questions about very thick service manuals, and the assistant sends each manual to Claude whole. Its developer wants to rule out any model that has room for fewer than 200,000 tokens and keep only those that can reason through a fault.

The Claude Models API reports the context window as `max_input_tokens`. With the Python SDK, the test `(m.max_input_tokens or 0) >= 200_000` applied to each model from `client.models.list()` selects the large ones, and `or 0` makes a missing value count as zero. It combines with a capability test, here for adaptive thinking:

```python
[m for m in client.models.list()
 if m.capabilities and m.capabilities.thinking.types.adaptive.supported
 and (m.max_input_tokens or 0) >= 200_000]
```

The list auto-paginates when iterated directly, so `.data` is not used. Claude Opus 4.8 passes both tests, with 1000000 input tokens and adaptive thinking supported.